An administrator at a logistics company has just finished connecting her organization's own encryption key to Anthropic. The configuration is saved, but she has no evidence yet that Anthropic can really use the key, and she would like to find out now instead of discovering a mistake later.

The Claude API has an endpoint for this check: Validate External Key, part of the beta organization API. It validates an external key config against the customer's KMS, the key management service where the key is held. She sends a `POST` request to `/v1/organizations/external_keys/{external_key_id}/validate` with the ID of her External Key. Anthropic tests the configured KMS key with an encrypt/decrypt roundtrip and reports the result in a `status` field: `success` if the roundtrip worked, or `failure` with an error message if it failed or timed out.